The owner of an Enterprise organization at an insurance brokerage turns on remote Cowork sessions on a Tuesday. By Wednesday most staff can run tasks on Anthropic's infrastructure, but the claims team reports that they still can't.

The difference lies in roles. Once an Enterprise owner turns on **Cowork in the cloud**, every member whose role is User, Admin, Owner, or Primary Owner gets it. Members whose role is set to **Custom** are handled separately: they receive it only when one of their custom roles includes the Cowork in the cloud capability. The claims team was placed on Custom, and none of their custom roles carries that capability. Adding it to one of the custom roles they hold is what gives them cloud sessions.